**None of our Mac users have admin rights. Won't the help desk have to type a password for every Claude Desktop update?**

That can be avoided through the installer you choose. For Macs whose users have standard accounts, deploy the `.pkg` of Claude Desktop 7.37095.0 or later, and updates install with no administrator prompt. Both parts of that recommendation count: the package format is the `.pkg`, and the version is 7.37095.0 or newer. Send it to enrolled Macs through the same software-distribution mechanism that you use for other apps, and check the version of the package in your catalog before the rollout.